**Q: If I give `anthropic_beta_deployment` a GitHub repo and skip the mount path, it shows up under `/workspace`, yes?**

Yes. For `resources.github_repository` in the Anthropic Terraform provider, `mount_path` is the mount path in the container, and its default is `/workspace/<repo-name>`. The repository itself is identified by `url`, its GitHub URL. Set `mount_path` when you want the repository somewhere else. This default differs from the one for `resources.file`, where uploaded files default to `/mnt/session/uploads/<file_id>`. Here is the `github_repository` attribute within `resources`, with both values supplied through variables:

```terraform
github_repository = {
  url        = var.repository_url
  mount_path = var.repository_mount_path
}
```